A status line script is the shell script whose output Claude Code displays in a bar at the bottom of the interface. Claude Code runs it once when a session starts, and resuming a session counts as a start. From then on, the script runs again on update triggers, such as a new assistant message arriving or `/compact` finishing.